The wildcard rule `*.relay.anthropic.com` replaces two individual firewall entries for the Claude Enterprise MCP tunnel client, `elm.relay.anthropic.com` and `maple.relay.anthropic.com`. Its benefit is that a hostname added later needs no firewall change. Networks that list hostnames one by one still get warning, because Anthropic gives notice before it adds a hostname. The wildcard stands in only for the tunnel client's hostnames, so `api.anthropic.com` and the stack's other destinations need their own rules.